# Worked Example: An Immersive Layout with the Layers API

The Layers API is the part of the Zoom Apps SDK that builds immersive video layouts and camera overlays. This example follows the summary in the zoom-apps-sdk skill of the partner-built Zoom plugin, found in Anthropic's knowledge-work-plugins repository.

Before the code runs, the app needs the `zoomapp:inmeeting` OAuth scope enabled in Zoom Marketplace, because `runRenderingContext` requires it. That one scope also covers `getMeetingParticipants`, `getMeetingContext`, `getUserContext`, `sendAppInvitation`, `shareApp`, `openUrl` and `authorize`.

```javascript
await zoomSdk.runRenderingContext({ view: 'immersive' });

await zoomSdk.drawParticipant({
  participantUUID: 'user-uuid',
  x: 0, y: 0, width: 640, height: 480, zIndex: 1
});

await zoomSdk.drawImage({
  imageData: canvas.toDataURL(),
  x: 0, y: 0, width: 1280, height: 720, zIndex: 0
});

await zoomSdk.closeRenderingContext();
```

The first call starts immersive mode, which takes the place of gallery view. Next, `drawParticipant()` places one participant's video feed, identified by `participantUUID`, at the top position fields `x` and `y` with a size of 640 by 480 and a `zIndex` of 1. The `drawImage()` call adds an overlay image whose `imageData` comes from `canvas.toDataURL()`, sized 1280 by 720 with a `zIndex` of 0. The last call, `closeRenderingContext()`, leaves immersive mode.

A running context is the Zoom surface an app occupies. The skill lists `inImmersive` for full-screen custom rendering through the Layers API and `inCamera` for the virtual camera overlay of camera mode. It also lists `inCollaborate` for Collaborate mode's shared state, `inPhone` for a Zoom Phone call app and `inChat` for the Team Chat sidebar.